**Transaction and reconciliation skills known to `tres-request-skill-update`**

`tres-request-skill-update`, the feedback skill of the TRES Finance plugin for Claude Code, lists these skills in its known-skills table, among others:

- `tres-asc845-swap-reprice-skill`: ASC 845 swap repricing to zero clearing account residuals
- `tres-explorer-tx-to-ledger`: add an explorer transaction to the TRES ledger
- `tres-tx-story`: transaction flow diagram and explanation
- `tres-recon-gaps`: reconciliation gap resolution
- `tres-asset-balance-validation`: balance validation against DeBank
- `tres-invoice-bill-matching`: match transactions to ERP invoices and bills
- `tres-cost-basis`: cost basis calculation, strategy, issues, reevaluations and exports
- `tres-rollup-rules`: sub-transaction rollup rules